**A smarter Claude model has a higher per-token price, so it always costs more to get a job done. Right?**

Not always. According to Anthropic's model selection article of July 24, 2026, the cost per task is often lower for more intelligent Claude models, especially at lower effort levels, even when the price per token is higher. The reason it gave is that more capable models often need fewer turns and less thinking time to get most tasks right.

The article raised a second drawback of beginning small. With a smaller model, it can be harder to tell whether a failure came from the model or from your setup.